`skill_authoring.md`, at `small-business/skills/build-agent/reference/skill_authoring.md` in the GitHub repository anthropics/knowledge-work-plugins, is the reference in Anthropic's Small Business plugin that fixes the structure of any skill the build-agent skill creates. It prescribes this layout:

```
skills/<name>/
  SKILL.md              required — frontmatter plus numbered steps
  reference/            optional — detail that loads on demand
    <topic>.md
```

`SKILL.md` is the only required file. A built skill has no `tests/` directory, because the plugin doesn't use them and a link to one that doesn't exist is a broken reference.